A driving school's C# scheduler needs plain reminder text from Claude Opus 4.6 on Amazon Bedrock, and it should fail clearly on machines without AWS credentials. Anthropic's C# SDK provides `AnthropicBedrockClient` in the `Anthropic.Bedrock` namespace. It is built from `await AnthropicBedrockCredentialsHelper.FromEnv()`, and a `?? throw` guard covers unconfigured credentials:

```csharp
using Anthropic.Bedrock;
using Anthropic.Models.Messages;

AnthropicBedrockClient client = new(
    await AnthropicBedrockCredentialsHelper.FromEnv()
    ?? throw new InvalidOperationException("AWS credentials not configured.")
);

var response = await client.Messages.Create(new MessageCreateParams
{
    Model = "global.anthropic.claude-opus-4-6-v1",
    MaxTokens = 256,
    Messages = [new() { Role = Role.User, Content = "Write a lesson reminder." }],
});

var text = string.Join("", response.Content
    .Select(block => block.Value)
    .OfType<TextBlock>()
    .Select(textBlock => textBlock.Text));
```

The chain unwraps each content block, keeps the `TextBlock` values and reads their `Text`. Because models numbered 4.6 or lower don't support API version `2026-10-21` on Bedrock, the latest SDK's default, the project pins the last major SDK version before it.